An in-house lawyer who wants to adjust a single setting in a corporate practice profile, such as an escalation contact or a module toggle, does not have to hand-edit YAML or sit through the full cold-start interview again. Anthropic's anthropics/claude-for-legal repository on GitHub provides a skill for this in its corporate-legal plugin. Phrases like "update my profile", "edit my config", "customize" and "change my [thing]" are its intended triggers, and it accepts as its argument the name of a profile section or a description of what should change. The skill is invoked as `/corporate-legal:customize`.